**Changing `add_results` for progress updates**

`add_results`, the function that writes tool results into `messages` in the sample Python async tool loop for the Claude Messages API, must change before the loop can send progress updates. It has to follow the rules for what happens after a response that you leave out of `messages`. It also has to tell a call's first running result apart from a progress update. Checking `status` won't do that, since both carry the same value.